**Q: If I route our company domain through two SSO apps in Claude, will each group's data be kept apart in its own child organization?**

No. The feature you mean is split domains, which lets one verified domain of a Claude parent organization sign in through more than one identity provider (an SSO application in your identity service, such as an Okta app integration). You also choose who sees each identity provider on the sign-in page.

Split domains change sign-in only. They don't separate data, and they don't decide which child organization someone lands in, so two login paths for one domain won't act as a data boundary. The feature is in beta for parent organizations enrolled in centralized management, on Enterprise plans and Claude Platform.